A gardening app's retry script has found the declined questions in last week's bulk run and now cannot resend them: the developer discarded the prompts after submitting, expecting to read them back from the output.

Results from Claude Message Batches, which run many Messages API requests asynchronously, do not contain the original request. Each result does carry a `custom_id`, so the application keeps its own copy of every request and uses that ID as the key. A Python dictionary is enough:

```python
prompts = {
    "garden-1": "Which common garden plants are toxic to dogs?",
    "garden-2": "When should I prune roses?",
}

for entry in client.messages.batches.results(batch_id):
    result = entry.result
    if result.type == "succeeded" and result.message.stop_reason == "refusal":
        original_prompt = prompts[entry.custom_id]
```

Here `batch_id` names a batch that has ended, and `refusal` is the stop reason given when a safety classifier declines a request. The recovered prompt goes into the retry for another model.